**Q: What architecture did Anthropic end up with for test selection?**

Anthropic took Claude's advice and gave its test selection service an in-memory data store, which offloaded much of the in-memory processing that the old single process had done. Sachin Malhotra described the design in September 2026. Any worker of the listener, the component that records CI test results, can process any result, append it to a journal in the store and move on without holding anything in memory. The workers are stateless and therefore horizontally scalable. A small separate consumer process rolls the journal up into per-test history every few seconds, and the selector, which picks the tests for each pull request, looks up the relevant history quickly.